`getLiveTranscriptionStatus()` is a method of the transcription client in the Zoom Video SDK for Web, the object returned by `client.getLiveTranscriptionClient()`. It returns a status object. The Zoom plugin's transcription guide reads three of its fields: `isLiveTranscriptionEnabled` for whether transcription is enabled, `captionLanguage` for the caption language and `translatedSetting` for the translation settings. The guide calls the method without `await`.

```javascript
const status = transcriptionClient.getLiveTranscriptionStatus();

console.log('Transcription enabled:', status.isLiveTranscriptionEnabled);
console.log('Caption language:', status.captionLanguage);
console.log('Translation settings:', status.translatedSetting);
```